**The credential error says my credentials are "managed by this environment." I assume I still just log in to AWS or Google Cloud again from my terminal?**

No. That wording means the app that launched Claude Code owns the credential, so the usual refresh steps don't apply. Skip commands such as `aws sso login --profile myprofile` and `gcloud auth application-default login` in this situation.

You have two options: retry, or contact your administrator. The rule is the same for three Claude Code messages: `AWS credentials expired or invalid`, `AWS authentication failed` and `Google Cloud credentials expired or invalid`. Read the hint in the middle of the message before you try any other fix, since it tells you whether the credential is yours to refresh.